**Lite report and full viewer: can either one stand in for the hill-climb status table?**

Only the full viewer can. A Claude eval hill-climb (`/claude-api hillclimb`) keeps a markdown status table with one row per round, and two builders can produce `report.html`.

The full viewer's Summary tab, at `report.html#tab=summary`, is exactly that status table. It is also sortable, and the diff drawer showing a round's change is one click away. After a round, the one-line chat headline can simply point there.

The lite report shows only the primary metric. The guardrail, perf, `$/run` and `spend` columns are carried by the markdown table, so with the lite report you paste that table under the headline. In both setups the table also stays current at the top of `narrative.md`.